**Changing an MCP webhook's lifetime later**

The lifetime negotiated when an MCP webhook subscription is created isn't fixed. A client can decide to refresh more often, less often, or to give a no-expiry subscription a finite lifetime again. SEP-3415, the MCP Events Extension proposal created 2026-10-05, makes this possible by renegotiating the TTL on each refresh, with the rules of the first subscribe applying unchanged. The client repeats `events/subscribe` for the same subscription key with a different `ttlMs`, then reads the new grant from `refreshBefore`.